The Brightcove MCP server is the component that connects Claude to a user's account on Brightcove, a platform for hosting, managing and delivering video. Once the account is connected, the user can work with the video content stored there in plain language. The server is offered through the Brightcove plugin listing in the Claude marketplace.